**Trying a prerequisite graph on a real course**

An instructor who wants to see a syllabus drawn as a graph of locked and movable weeks can do so from the web or from the desktop. In either place, the instructor uploads the syllabus to a conversation and asks about topic dependencies, and the graph shows up within the reply. The product is Claude, and the address for it is claude.ai.